**My notes say anything you POST under a session's path is `sessions.update`. Does that rule cover archiving a thread on Claude Models on Google Cloud (Anthropic managed)?**

Fix your notes, because the archive routes break that rule. Both of these need the Google Cloud IAM permission `sessions.archive`:

```
POST /v1/sessions/{session_id}/archive
POST /v1/sessions/{session_id}/threads/{thread_id}/archive
```

The first archives a whole session, and the second archives one thread within it. `sessions.update` authorizes neither; it covers updating the session, sending events, and adding, changing or removing session resources. `roles/claude.user` and `roles/claude.admin` include `sessions.archive`. A caller with only `roles/claude.viewer` can read threads through `sessions.get` but gets an HTTP 403 error when it tries to archive one.